Rob Seaman, Chief Product Officer of Slack at Salesforce, commented on the Claude and Slack integration that Anthropic announced on October 1, 2025. He said: "Every company is on its way to becoming an agentic enterprise, where AI agents work hand-in-hand with humans." In his view, partnering with Anthropic to integrate Claude into Slack and Slack context into Claude accelerates that journey.